For its hardest cryptic clues, a crossword-construction tool turns up how much effort Claude spends by setting a level in a message partway through the session. The developer wonders which level applies once the session has been condensed.

The setting is per-message effort, carried in a `role: "system"` message. The condensing is on-demand compaction, a Messages API beta on select models (header `compact-2026-09-04`), which replaces earlier messages with a summary called the `compaction` block. If the system message sits in the summarized range, its effort level is not carried over.

Turns then fall back in this order: the request's top-level `output_config.effort` if the tool sets it, otherwise the model's default. That holds until a later message sets a level. To keep the higher level, the tool states it again in a `role: "system"` message right after the next new `user` turn and leaves that message in place.